A systems engineer at a logistics company, Tomasz, is copying an outbound host list from a recommended example into two deployments of Claude Desktop on third-party (3P). One deployment sits on a Claude apps gateway. The other is a group of warehouse laptops running a release older than 19.28495.0. He wonders whether the key can be pasted in unchanged.

For both deployments he has to rename it. The key that the security profiles call `allowedEgressHosts` has an earlier name, `coworkEgressAllowedHosts`. The earlier name is the one to write on a Claude apps gateway, and also before Claude Desktop 19.28495.0. If Tomasz is borrowing the value from the Restricted profile, his entry becomes:

- `coworkEgressAllowedHosts`: `["*.example.corp"]`

He replaces the example host pattern with his own. The profile tables themselves list the key under its current name, `allowedEgressHosts`.